A grant-writing service starts agent runs for each customer on Claude Managed Agents, from both a staging and a production backend. Its database has a hand-filled "environment" field for each run, and the field is often wrong.

The platform reports the true location. Read the `anthropic-workspace-id` header from the response that creates a session, and store it with the session record. Its value is the `wrkspc_`-prefixed ID of the workspace, the subdivision of the organization, that the session belongs to.

No new technique is required. The accessors that read this header on the Messages API also work on other Claude API endpoints, the Claude Managed Agents APIs among them. In the Python SDK, the Messages version calls `client.messages.with_raw_response.create(...)` and then reads the header:

```python
workspace_id = response.headers.get("anthropic-workspace-id")
```

The header is absent if the request fails before authentication completes, as with a 401 error.